Rafael maintains his firm's internal Claude plugin and has started copying it into two repositories, one meant for colleagues on claude.ai and one for developers in Claude Code. The copies are already drifting apart.

A single repository is enough. For an organization on a Team or Enterprise plan that rolls a plugin out through both claude.ai organization settings and Claude Code managed settings, the first step is laying out one Git repository as a marketplace. The plugin goes in the repository, together with a file that lists it:

```
.claude-plugin/marketplace.json
```

Both routes then point at that repository: it is added in organization settings on claude.ai and registered in managed settings with `extraKnownMarketplaces`. Rafael should check it against the organization sync rules first, since they are stricter than Claude Code's.